A reviewer will not approve a change to the claude-for-msft-365-install plugin's cleanup script until someone shows evidence that users' saved chats survive it.

The plugin's `verify` skill provides that evidence with a before-and-after snapshot, taken against the real `$HOME`. It records the storage tree (`WebsiteData`) and the manifest tree (`wef`) for each Office app, sorted, then diffs the two snapshots:

```bash
snap() {
  for app in Excel Word Powerpoint; do
    find "$HOME/Library/Containers/com.microsoft.$app/Data/Library/WebKit/WebsiteData" \
         -type f -exec stat -f '%N %z %m' {} \; 2>/dev/null
    find "$HOME/Library/Containers/com.microsoft.$app/Data/Documents/wef" \
         -type f -exec stat -f 'WEF %N %z' {} \; 2>/dev/null
  done | sort
}
snap > before.txt;  <run the script>;  snap > after.txt;  diff before.txt after.txt
```

Because manifests and storage sit in different subtrees, the diff should show only the removed manifest. Since this test runs on the real machine, the skill also says to restore any planted files and re-diff, confirming that the machine was left as it was found.